**Does the text I write for each tool actually matter, or does Claude just look at the parameters?**

It matters a great deal. In tool use with the Claude API, each tool you define has a name, a description, and a JSON Schema for its inputs. The description is Claude's main guide to when and how the tool should be used, so write it in detail. Cover the trigger as well as the function, for example: "Call this when the user asks about current prices or recent events." Give every property in `input_schema` its own description too, the way a `location` field might say "City and state, e.g., San Francisco, CA". Where a parameter accepts only a fixed set of values, list them with `enum`.